**Our designer would love virtual backgrounds in the browser app we're building on Zoom's Video SDK. Am I right that Safari users would miss out? And what about everyone else?**

You're right about Safari. The Video SDK web reference in the partner-built Zoom plugin (anthropics/knowledge-work-plugins) marks virtual background as unsupported on Safari in its compatibility table, and its Safari notes repeat the point: "Virtual background not supported". The feature is listed as supported on Chrome 80+, Firefox 90+ and Edge 80+. Firefox is the one to watch, because its minimum for virtual background is higher than the 75+ listed for video, audio and screen sharing. Chrome and Edge keep the 80+ minimum that they have for those features.